Apple's Q3 FY2023 financial statements PDF gave no explanation of what drove changes in net sales, and it carried no forward-looking commentary, product launch information or guidance. Claude Haiku 5.5, acting as an extraction sub-agent in the Claude Cookbook recipe "Using Haiku as a sub-agent", did not supply that missing material in the sample run. At both of those points in its report it marked the gap with the same words: "Not reported in this document."